An amateur hockey league's stats assistant on `claude-opus-5-6` stores each script Claude writes alongside the database queries it triggered. The developer pairs them by their position in the conversation and no longer trusts the pairing once several scripts appear.

Programmatic tool calling on the Claude API (code execution tool `code_execution_20260120` or later) provides an explicit link. Each script run appears as a `server_tool_use` block with an `id`. Each `tool_use` block produced by that run repeats the ID in `caller.tool_id`:

```json
{
  "type": "tool_use",
  "id": "toolu_xyz789",
  "name": "query_database",
  "input": {"sql": "<sql>"},
  "caller": {"type": "code_execution_20260120", "tool_id": "srvtoolu_abc123"}
}
```

This query came from the `server_tool_use` block whose `id` is `srvtoolu_abc123`. Index the runs by `id` and look up each call by `caller.tool_id`. A direct call has no parent run, and its `caller` is just `{"type": "direct"}`.